A letterpress artist has barely used AI, though he has spent years working with a printer who produces his editions. He worries he has no material to bring to a course exercise about collaboration.

He has plenty. Part II of the exercises in "The 4D Framework" lesson of Claude Academy's AI Fluency for Creative Work course, titled "Now find your own loops," asks learners to pick a collaboration of their own. It can be with an AI system, with a human such as an editor, printer, contractor, or co-writer, or one of each. His printer qualifies. In that relationship he looks for the Two Nested Loops: the inner loop of Description and Discernment, which runs inside the work, and the outer loop of Delegation and Diligence, which runs around it.